`review_expiry_days` doesn't carry over from one Terraform apply to the next. It holds the number of days after which Safety Case files and your team's responses expire in an Amazon S3 bucket set up as customer-owned storage for Enterprise Frontier Safeguards (EFS, beta). An apply that omits it sends the expiry back to the default, 2,555 days. To keep a custom number, pass it with every apply.